Beatriz administers a university lab where Claude Code is preinstalled and centrally configured. Students keep running setup diagnostics in the middle of their sessions and then email her about configuration that they are not supposed to change.

The diagnostics come from `/doctor`, Claude Code's setup checkup skill, which can also be invoked as `/checkup`. Setting `DISABLE_DOCTOR_COMMAND` to `1` hides both names. It is useful for managed deployments like hers, where users shouldn't run setup diagnostics from a session. She adds it to the lab's `settings.json`:

```json
{
  "env": {
    "DISABLE_DOCTOR_COMMAND": "1"
  }
}
```

The variable affects only the in-session skill and its alias. The `claude doctor` terminal command still runs, for Beatriz and for any student at a shell prompt.